A recruiter with a sprained wrist spends her day in the browser and gives Claude instructions in the panel beside her tabs. Typing hurts, so she has been speaking into her phone's notes app and pasting the text across.

She can speak to the panel itself. The Cowork notes for Claude Desktop v1.37937.0, dated 2026-08-25, added dictation in the Claude in Chrome side panel. There is one setup step: she has to allow the microphone once in the settings of the Claude in Chrome extension. After granting it there, she can dictate her requests in the side panel and drop the detour through the phone. If dictation doesn't seem to hear her, that microphone permission in the extension's settings is the step to confirm.